**Self-hosted Claude Managed Agents, model gateway, one API key that rarely changes. Simplest config?**

Use the `env` supplier and tell the server which environment variable to read:

```yaml
inference:
  provider: gateway
  credentials:
    supplier: env
    env:
      var: GATEWAY_API_KEY
```

Here `GATEWAY_API_KEY` is a name you choose, and the key lives in that variable in the server's environment. The setting `inference.credentials.env.var` (or `CMA_INFERENCE__CREDENTIALS__ENV__VAR`) is required with `env` and has no default. Its value is the variable's name, never the secret, because credentials don't go in the settings file. The snippet covers only the credential. The `gateway` provider also requires `inference.gateway.url`, `inference.gateway.format`, and `inference.gateway.model_map`.